**Q: I've built a few integrations, and clicking through a web UI seems clumsy. Why doesn't job-post-builder just host the offer letter at a link and pass that to the DocuSign API?**

Because of what the letter contains. According to the job-post-builder skill in Anthropic's Small Business plugin, the DocuSign API takes no file uploads and accepts only an existing account template or a URL it can fetch without credentials. An offer letter names a person and states their pay, so the skill rules out placing it at a publicly reachable address to satisfy the connector, calling that "not an option at any convenience." The browser flow avoids the problem: the file is uploaded from the user's own logged-in DocuSign session, and nothing is ever published.